# Troubleshooting: organization and user profile calls in the Anthropic TypeScript SDK

These entries cover the `client.organization` and `client.userProfiles` namespaces of the Anthropic TypeScript SDK, where `client` is the SDK client.

**"I have no organization ID to pass to `retrieve`."** None is needed. `client.organization.retrieve()` has an empty argument list. It calls GET /v1/organizations/me and returns `OrganizationInfo`.

**"I cannot find `create` or `delete` on `client.organization.apiKeys`."** The SDK's API reference lists only three methods there. `list({ ...params })` sends GET /v1/organizations/api_keys and returns an `APIKeysPage`. `retrieve(apiKeyID)` sends GET /v1/organizations/api_keys/{api_key_id}. `update(apiKeyID, { ...params })` posts to that same path. The last two both return an `APIKey`.

**"My test double for profile updates never matches."** Check which verb it expects. `client.userProfiles.update(userProfileID, { ...params })` uses POST on /v1/user_profiles/{user_profile_id}, so a stub registered for PUT or PATCH will not match. The remaining profile methods map as follows:

- `create({ ...params })` is POST /v1/user_profiles and returns a `UserProfile`.
- `retrieve(userProfileID, { ...params })` is GET /v1/user_profiles/{user_profile_id} and returns a `UserProfile`.
- `list({ ...params })` is GET /v1/user_profiles and returns a `UserProfilesPageCursor`.
- `delete(userProfileID, { ...params })` is DELETE /v1/user_profiles/{user_profile_id} and returns a `DeletedUserProfile`.

**"Where is the call that creates an action URL for a profile?"** It is in a nested namespace, `actionURLs`, with `URL` in capitals. The profile's ID comes first:

```ts
client.userProfiles.actionURLs.create(userProfileID, { ...params });
// POST /v1/user_profiles/{user_profile_id}/action_urls
```

The returned object is a `UserProfileActionURL`, which is a different type from the `UserProfile` that `client.userProfiles.create` returns.